The Claude Code Migration Kit, Anthropic's starter kit for large-scale language migrations, warns about resource use when parallel agents run long test commands: they exhaust sockets, disk and process limits. The kit's `settings.json` denies test commands to agents in fix loops, but it notes that heavy suites may need more. On top of the deny rules, such suites may require OS-level resource isolation, with cgroups given as an example.